Ties and balances in `./out/model.xlsx` get a second check after `builder` writes that file in Anthropic's Model Builder managed-agent template. The re-check falls to a separate leaf worker that has no connectors and does not hold `Write`; its only tools are `Read` and `Grep`. In the anthropics/financial-services repository, this worker is named `auditor`.